When an admin on a Claude Enterprise plan needs to block a connector, or to lift a block that is already in place, both actions are available through an API. The feature is in beta and does not extend to HIPAA organizations. Setting and removing blocks belongs to the connector endpoints of the Admin API, which Anthropic announced on December 9, 2026.